`lib/managed-agents/reducer.ts`, the reducer of the assistant-ui × Claude Managed Agents quickstart in anthropics/claude-quickstarts, folds a session's events into chat messages and is meant to stay pure. The project's CLAUDE.md spells this out as "no fetch, no React, no clocks." It gives two reasons for the rule: purity keeps the reducer testable, and it keeps replay identical to live.